# Review notes on a draft of project instructions

A teammate drafted project instructions for a new project in Claude Code. Projects are in public beta on Pro, Max, Ultra, Team, and Enterprise plans, and the instructions are the brief each thread (the session that does one task) starts from.

```text
Fix the bugs I send you.
Watch each pull request and fix CI failures.
```

**Line 2 restates a default.** Once a cloud thread opens a pull request, it already watches it with auto-fix on unless told otherwise, regardless of whether auto-fix is on for your other cloud sessions. The thread pushes fixes when CI fails, addresses review comments, and replies in the thread when checks pass and the pull request is ready for you.

**The branch is unstated.** Left alone, a cloud thread that changes code creates a new branch from the repository's default branch. This team works from `develop`, so the instructions should say so.

**Pull request timing is unstated.** A cloud thread opens a pull request when asked, but it can also open one on its own for a bug fix or another concrete change. To restrict that, or to change the starting branch, write it in the instructions or in the task.

Suggested revision:

```text
Start branches from develop.
Run the test suite before reporting back.
Open a pull request only when I ask.
Ask me before deleting any files.
```

The revision covers the target branch, how work is checked, and what needs a go-ahead. Before sending a whole batch, try one small real task or a thread Claude suggested, then open the finished thread to see its report and what it did on its branch.